Two features of a city marathon's runner app, a training-tips chat and a race-day FAQ, both call models through Claude in Microsoft Foundry. The developer promised the organizers that the Azure bill would list input and output tokens separately, and now has to check that promise.

It won't hold. Claude in Microsoft Foundry bills through the Azure Marketplace in Claude Consumption Units (CCUs), and the Azure bill shows a single CCU line item. Azure Cost Management likewise shows aggregated CCUs. Anthropic has already rated the tokens in USD, applied any negotiated discount, and converted the result at $0.01 USD per CCU. What the organizers can read from Azure is the total: a line of 12,500 CCU represents $125 USD in fees, before tax.